**The EFS terms on Claude Platform**

The Enterprise Frontier Safeguards (EFS) terms on Claude Platform are a single set that covers both EFS, which is in beta, and Enterprise Data Controls. A company that wants either one has to accept them. Acceptance happens in the Verification Portal, Anthropic's site for applying to programs: the company confirms the program requirements and then accepts. The company can't undo that acceptance by itself.